When a research preview tunnel's page in claude.ai shows neither a **Beta** badge nor a **Beta token**, the Claude Enterprise organization doesn't have access to MCP tunnels yet. Having taken part in the research preview is not enough, since that earlier access isn't transferred. The fix is a request to the Anthropic account team. Seeing either the badge or the token confirms that access to MCP tunnels is in place.